**We're running a self-hosted environment for Claude Managed Agents. Where in the Python or TypeScript SDK are the calls for the work side of it?**

Look under the environments resource. Managed Agents, which is in beta, groups these calls as environment work, and they apply to self-hosted environments. Python and TypeScript share three client methods:

- `client.beta.environments.work.poller`
- `client.beta.environments.work.stats`
- `client.beta.environments.work.stop`

Next to them is `client.beta.environments.work.worker(...)`, a factory that returns the self-hosted worker class, `EnvironmentWorker`. You can also import that class directly, from `anthropic.lib.environments` in Python or `@anthropic-ai/sdk/helpers/beta/environments` in TypeScript. Managing the environment record itself uses the ordinary methods, such as `client.beta.environments.create` and `update`.